Every release makes Dana nervous. She maintains the login system for a scheduling service, and she once shipped a change after which an old reset link kept working although a newer one had been sent. She wants the same set of checks each time, with a clear account of any differences.

`auth-regression-pack`, a skill in the Proxy Mail QA plugin on the Claude marketplace, runs a repeatable check of an app's sign-up, password reset and invitation emails and links, using Proxy Mail QA test inboxes. Two cases it includes are link reuse and replaced links, and the second matches Dana's earlier bug. The run ends in a report that says what changed. Because the check is repeatable, she can run it again for each release and read that report.